The Skills view is an addition to Claude Tag analytics listed in the Claude Code 2.1.311 changelog. It shows how often Claude runs each attached skill in Slack channels, and it shows which skills go unused. The addition came with Usage links in admin settings.